Every time Devendra rebuilds the image his company's Claude sessions run on, he opens a session by hand, types a question, and watches for an answer. He sometimes skips the ritual on busy days and would prefer that the pipeline did it.

Claude Code self-hosted environments (public beta, Team and Enterprise plans) run cloud sessions on a runner image the organization maintains, and a script can exercise that image as a CI smoke test. The script targets a test environment and performs four steps:

1. Create a session.
2. Read Claude's reply.
3. Send a follow-up message.
4. Read the reply to the follow-up.

Running this loop verifies the runner image, git access, and any custom tools. Devendra runs it before rolling the new image to his production environment, so a change is checked before it is promoted.